**Porting the Chat SDK × Managed Agents quickstart to a webhook surface**

The Chat SDK × Claude Managed Agents quickstart (anthropics/claude-quickstarts) relies on a web shortcut: the browser creates a Managed Agents session and uses its ID as the conversation ID. That shortcut does not carry over to a webhook surface, meaning a chat platform that delivers messages by webhook. Such a surface has no browser to create a session. The handler must instead create one for each new platform thread and keep the mapping between them, either in thread metadata or in a small table.